An engineering manager at a game studio has given push access to several short-term contractors he has never met, and he is thinking about switching on automated security checks for incoming changes. Anthropic's warning for the Claude Security plugin for Claude Code applies directly to him. Its pull request review, announced in beta on Nov 24, 2026, should be used only in a repository where he trusts everyone who can push. The reason is that text or code in a pull request can steer the scan, have the scan run that code, and use the credential of the GitHub Actions job. So before adding the workflow file, he goes through the list of people with push access. If he can't trust all of them, that repository doesn't meet Anthropic's condition.